**A value of 0.97 passes on Claude Sonnet 4.6 and fails on Claude Opus 4.7**

On Claude API version `2023-06-01`, a request to Claude Sonnet 4.6 may carry 0.97 for `top_p` with or without thinking. It fits both the 0.95–1 window for thinking and the 0–1 window for no thinking, which Opus 4.6, Opus 4.5 and Haiku 4.5 share. Claude Opus 4.7 returns a 400 error, because 0.99 is the one number that Claude 4.7 and later models and Mythos Preview take. Raising it to 1 also fails on Claude 4.7 and later, although the field's description says 0.99 or more.